A two-person team runs an MCP server for a logistics firm. Their route-optimization tool calls take many minutes, while their prompts and resources return quickly. They have time to add fetch-later behavior in one place, and they fear the protocol demands all or nothing.

In the design of SEP-1686 (Tasks), the Model Context Protocol proposal created 2025-10-20, the server chooses which requests support task augmentation, meaning metadata that lets a client poll for a result. If the server doesn't support tasks for a request type, it ignores the task metadata and processes the request normally. The team can begin with its high-value operation, `tools/call`, and expand later based on actual usage, without protocol changes or version negotiation.

SEP-1686 is preserved as a historical record of the experimental tasks feature in the `2025-11-25` specification; the current specification is authoritative.